`allowedEgressHosts`, the egress allowlist of Claude Desktop on third-party (3P), restricts MCP Apps in Code sessions. An MCP App widget is one that an MCP server returns, and for a widget from one of the session's own MCP servers, Claude Desktop applies the list itself. The widget can load from a public website only when the widget names that site and the list also includes it.